**Different addresses for usage numbers and for events**

Marcus maintains observability for a game studio. His collector takes metrics at one URL path and logs at another, so a single shared address does not suit Claude Code's telemetry.

Claude Code's OpenTelemetry export offers per-signal variables that override the general `OTEL_EXPORTER_OTLP_ENDPOINT` or `OTEL_EXPORTER_OTLP_PROTOCOL` for one signal. Metrics use `OTEL_EXPORTER_OTLP_METRICS_ENDPOINT` and `OTEL_EXPORTER_OTLP_METRICS_PROTOCOL`; logs use `OTEL_EXPORTER_OTLP_LOGS_ENDPOINT` and `OTEL_EXPORTER_OTLP_LOGS_PROTOCOL`. Each protocol variable accepts `grpc`, `http/json` or `http/protobuf`.

```bash
export CLAUDE_CODE_ENABLE_TELEMETRY=1
export OTEL_METRICS_EXPORTER=otlp
export OTEL_LOGS_EXPORTER=otlp
export OTEL_EXPORTER_OTLP_METRICS_PROTOCOL=http/protobuf
export OTEL_EXPORTER_OTLP_METRICS_ENDPOINT=http://localhost:4318/v1/metrics
export OTEL_EXPORTER_OTLP_LOGS_PROTOCOL=http/json
export OTEL_EXPORTER_OTLP_LOGS_ENDPOINT=http://localhost:4318/v1/logs
```

On v2.1.217 or later, managed settings can block this. If they set the general endpoint, Claude Code removes developer-set per-signal endpoints at startup, and a managed general protocol removes developer-set per-signal protocols. Sessions exporting to the Enterprise Admin Console's collector ignore endpoint and protocol variables.